**Prompt rounds in a cost-reduction search: how many to run**

An eval-driven cost-reduction search tries to lower the cost of a Claude-powered app at equal or better quality, typically during a migration from an older model and prompt to a current one. One of its levers is the prompt. A prompt round is one cycle of editing the prompt and measuring the variant on the app's eval against the incumbent, meaning the best configuration found so far.

The returns from these rounds arrive early. Wins come in rounds 1-2, so a team entering its third round should expect little further saving. Two limits govern the activity. The first is a local test: when two consecutive variants fail to beat the incumbent beyond the noise band, prompt editing stops. The noise band is the range within which eval results vary from run to run, and a variant that looks better only inside that range has not beaten the incumbent. The second limit is a ceiling of about 3-4 rounds per model, which applies even if the local test has not yet fired.

Effort, the Claude API setting that affects how deeply the model thinks, follows a comparable curve and uses the same yardstick. Savings from lowering it saturate stepwise: every step down saves less than the step before, while variance grows. The descent ends once the differences fall inside the noise band.

These patterns describe the expected shape of results, and a team should re-measure them on its own eval.